**Q: I was browsing Anthropic's Small Business plugin and found a file called response_patterns.md under speed-to-lead. What's in it?**

A: It is a reference file for the speed-to-lead skill, which handles inbound inquiries from prospective customers. The file lives in the anthropics/knowledge-work-plugins GitHub repository at `small-business/skills/speed-to-lead/reference/response_patterns.md`.

It does two jobs. First, it sets a reply structure for each bucket that an inbound lead can be sorted into: Qualified, Hot, Unclear and Out of scope. Second, it defines the format of the digest, the summary the business owner reads after a scheduled run of the skill. Each bucket comes with an example reply, and the digest comes with a template and a worked overnight example.